**Questions and answers: editing a Claude artifact in place**

*What did Anthropic announce?*

A beta that lets people ask Claude to change an artifact from inside that artifact. The Claude changelog entry is dated November 30, 2026, and is filed under the Artifacts feature for the Individual account type. It described the beta as rolling out to some Pro, Max, and Ultra accounts.

*What problem is it meant to solve?*

The trip back to the conversation. According to the changelog, the point of asking from inside the artifact is that "small tweaks no longer mean switching back to the chat." The user stays in the artifact and makes the request there.

*How is a request made?*

Through the Claude icon, which sits in the corner of the artifact. The user selects it and types the change they want.

*Does it work on every artifact?*

No. Two conditions apply together: the artifact must be eligible, and the user must be able to edit it. An artifact that the user cannot edit falls outside the beta as announced.

*What happens to the artifact after an edit?*

Each edit saves as a new version. Suppose a user asks for three small tweaks, one after another: each of the three edits is saved as its own new version.

*Can a change be taken back?*

Yes. An edit made from inside the artifact can be reversed with Undo.